**I'm already on v2 of Anthropic's Go SDK, so the Managed Agents names should be settled, but I get `unknown field` for `OfBetaManagedAgentsAgent`. Is my install broken?**

The spelling differs between v2 releases, so check that first. The latest Go SDK removed a stray `s` from six beta union field names, while older v2 versions still have it. On an older v2 release, that field is `OfBetaManagedAgentsAgents`, and on the latest it is `OfBetaManagedAgentsAgent`.

Whenever Go flags one of these names as `undefined` or as an `unknown field`, try the alternative spelling. That also covers pairs such as `OfBetaManagedAgentsAdvisors` and `OfBetaManagedAgentsAdvisor`. Go SDK v2 is the major version that moves to Claude API version 2026-10-21.